**Q: Cost Basis Inventory is listed under the BALANCE entity type in TRES Finance, so I trigger it with `organizationBalance` like the other balance reports, correct?**

No, this report is an exception. The tres-report-create skill in the TRES Finance plugin for Claude Code says `COST_BASIS_INVENTORY` is triggered through the `transaction` query, not `organizationBalance`. It also requires exactly one asset-class id in `children_Asset_AssetClass_In: [String]`. You may optionally add `children_BelongsTo_In: [String]`, with at most one value. If the asset class is missing, or you supply several, the report finishes with `status: ERROR` and the message "must select exactly one asset class".